Half of every summary from a marathon training app is the coach's own physiology explanations, while the runner's remarks about a sore knee shrink to three words. The app runs on Claude Fable 5.1 and produces these summaries in its own code, a practice called client-side compaction.

The recommended instruction reverses that balance. It lists six required items (problems, options, decisions and constraints, status, open matters, hard-to-reconstruct details), then says:

```text
Be complete on these even at the cost of length; keep everything else concise.
```

It also treats the two speakers differently. What the runner said, asked for, shared or established is kept carefully and close to their own words. The model's explanations and reasoning can be condensed much further, down to what they concluded or produced, such as the revised weekly plan. That trimming has one condition: nothing belonging to the six items may be dropped.